A design system in Claude Design is generated by Claude from brand files and assets that the user brings in, such as logos, slide decks, screenshots, typography specs and anything else that gets reused. These can arrive as raw uploads, design files, or a GitHub repo. Claude analyzes them and produces the system, and a user can keep more than one. From then on, Claude builds with those components, checks its output against the system, and corrects it before the user sees it. Anthropic product designer Nate Parrott described this on July 24, 2026, when Claude Design was in beta.